November 30, 2026 is the date that Anthropic set for retiring one of its models from the Claude API. That model is Claude Sonnet 4.5. Anthropic announced the date on September 30, 2026, in a changelog entry labeled "Deprecated" and headed "Claude Sonnet 4.5 retires on November 30", which left API users two months between the notice and the retirement.